Consider a custom video encoding tool whose first reply to Claude is "Encoding has begun, output to follow", sent without a `status` field. The Claude Messages API counts that reply as the call's final result, so a second result for the call is refused with a 400 error. The text plays no part in the decision. To leave room for further results, the application must answer the call first with a running result, which is a `tool_result` carrying `status: "running"`.